A landscape-design studio keeps planting plans in Claude Enterprise projects, and its developer has scheduled a bulk download for year five. His reasoning: he read that the Compliance API keeps things for 6 years, so the plans must expire then.

That figure belongs to the Activity Feed, the Compliance API's log of who did what and when, and it is independent of the organization's content retention policy. Chat, file and project content follows the retention rules configured for the organization, which are indefinite by default, unless a user deletes the content sooner.

The download schedule should therefore come from the studio's configured rules and from the chance of user deletion. Chat content that users delete in claude.ai can't be recovered through the Compliance API, so he should export it beforehand. Message bodies and file contents come from the chat, message and file endpoints with a Compliance Access Key carrying `read:compliance_user_data`.